The export step of canva-creator, a skill in Anthropic's small-business plugin, turns each successful Canva design candidate into a permanent PNG. Over REST, it posts an export with `format.type: "png"`, polls the job until success and captures `urls[0]`:

```
POST /v1/exports
GET /v1/exports/{job_id}
```

The alternative is the Canva MCP tool `export-design`, called with the design ID. The resulting permanent URLs are embedded in previews and attached to the HubSpot post later. The thumbnail in the autofill response is never used downstream.